**In the Claude Console I have the Developer role and can see session traces. Shouldn't that let me send events to a session too?**

Viewing traces and sending events are separate permissions. The Developer role in the Claude Console can view session traces, but sending events to sessions is a permission of the Admin role and is not among the Developer permissions.

The Admin permission also has a condition: it applies to active sessions, meaning sessions that have not been archived. If you need an event sent to an active session, ask an Admin to do it, or ask about a role change, since Admins manage users and their role assignments.